**Q: What made Mid-Ohio Food Collective pick Claude over other AI tools?**

Its engineers tried several AI tools, and over the six months before Anthropic's case study they found that most of the organization had settled on Claude. The deciding moment was a state-rules problem for FreshTrak, the Food Collective's pantry software. Given the full FreshTrak codebase and a new state's regulations, Claude Code produced a working, tested implementation that respected how the platform was already built. Nick Davis, Chief Innovation Officer, said: "Other tools could write a function. Claude understood the whole system." He added that it read the code "the way a senior engineer who had been here for years would read it."